When the App Store or Play Store on a device classifies a person as younger than 18 based on their account information, the Claude mobile app can refuse account creation or sign-in. The age judgment comes from the app store, and a Claude account is open only to people aged 18 and over. What the person sees in this situation is the minimum age requirement message.